**Prefix check on Claude Mythos 5.2**

The prefix check catches changes to `system`, `tools`, or earlier messages made mid-conversation when thinking blocks are then sent back. On Claude Mythos 5.2, a request that fails it gets a 400 error. On Amazon Bedrock, this error is a breaking change from Claude Mythos 5.1. If your code changes any of those parts between requests, test it for prefix check failures, and run the test against `claude-mythos-5-2`.